Two founders disagree about whether their company should open up a market abroad at all, and one of them asks their in-house lawyer whether the team's Claude planning tool could settle the argument. The lawyer's answer is no. The `international-expansion` skill in the employment-legal plugin of Anthropic's claude-for-legal repository assumes that the expansion is already decided. In its own words, it "is not a 'should we expand?' framework."

The skill is an implementation-planning framework, so it starts after that decision. Its intake asks which country, which roles, how many hires are planned in the next 12 months and when the first person needs to start. The founders have to resolve whether to go first. Once they have, the lawyer can load the skill through `/expansion-kickoff` to plan how the hiring is carried out.